`WorkspaceRateLimitType` is the set of values allowed in the `type` field of a `limits` item in the Claude API's Set Workspace Rate Limits endpoint (`POST /v1/organizations/workspaces/{workspace_id}/rate_limits/{rate_limit_id}`). The field names the rate limiter whose workspace override is set or cleared. It accepts nine values:

- `fast_itpmca`
- `fast_otpm`
- `input_tokens_per_minute`
- `input_tokens_per_minute_cache_aware`
- `output_tokens_per_minute`
- `requests_per_minute`
- `tokens_per_day`
- `tokens_per_minute`
- `tool_uses_per_second`